While Claude worked through a refactor, a mobile developer lined up three follow-up messages and then realized the last one should go first. He also had a screenshot of a broken layout that he wanted to use to redirect the work.

Both needs were met in the Code tab of Claude Desktop by v1.18286.0 (2026-07-02). That release added drag-to-reorder for queued messages, the ones waiting their turn to be sent. He dragged the third message to the top instead of deleting and retyping the queue.

The release also made Steer work for messages that include images. His message with the screenshot attached could therefore be sent with Steer, with no need to remove the image and describe the layout problem in words.